**Q: Are resuming and forking the same thing in the Claude Agent SDK? I've been treating them as synonyms.**

They are separate options that do different jobs. The `resume` option continues a stored session, and it has that name in both TypeScript and Python. Branching a session is handled by `forkSession` in TypeScript and `fork_session` in Python.

Choose by what you want: to carry on with a session that was stored earlier, look at `resume`, and to branch a session, look at `forkSession` / `fork_session`. Both are fields of the options object (`Options` or `ClaudeAgentOptions`). The working directory matters here too, because Claude Code reads it to determine which project a stored session belongs to. You set that directory with `cwd`.